**Decision Guide: Which SAP HANA CLI Category Fits the Task**

SAP HANA CLI, a plugin for Claude Code, sorts its key capabilities into eight categories: schema exploration, object inspection, data tools, performance monitoring, security, backup & recovery, system administration, and developer tools. This guide covers four of them and matches each to the work it handles.

**If data has to move in or out of the database,** look to the data tools. They import and export CSV, Excel and JSON.

**If the quality of the data is in question,** the data tools apply again, since they include data quality profiling and validation.

**If the concern is expensive statements, memory usage, blocking sessions or deadlocks,** the category is performance monitoring, which covers all four.

**If the system as a whole needs attention,** system administration is the match. It provides health checks, diagnostics and INI configuration.

**If something new is being built,** turn to the developer tools, which handle CDS generation, code templates, test data and HDI container management.

Two boundaries are worth noting. Memory usage belongs to performance monitoring, while health checks belong to system administration, so a review of both draws on two categories of the plugin. Test data sits among the developer tools rather than the data tools, whose scope is import, export, profiling and validation.